An engineer inherits a Go service that sends shipping manifests to Claude for a freight company. Reading through it, he finds that every file upload attaches the string `files-api-2025-04-14`, and nobody on the team remembers why.

That string is the older beta header for the Claude Files API, the feature for uploading a file and referring to it by ID in later message requests. The Files API has since left beta, so current Go code calls `client.Files` without that header. Older code that still sends it should be migrated off it.

For the freight service, he first confirms that the Anthropic Go SDK is at version 1.65.0 or later, which the header-free usage requires. He then moves the uploads to `client.Files.Upload` and stops sending `files-api-2025-04-14`.